# Worked example: a Claude Code mod that alerts Claude to failing checks

The goal is a mod that polls a pull request's checks once a minute and brings Claude in when one fails. In this JavaScript hook, `$` is the Claude Code mods API, and `hasFailure` is your own function that reads the command's JSON output.

```javascript
on('session.start', async ($, e, next) => {
  let reported = false
  $.clock.every(60_000, async () => {
    const status = await $.process.run(['gh', 'pr', 'checks', '--json', 'state'])
    if (!reported && hasFailure(status.stdout)) {
      reported = true
      $.prompt.submit({ text: 'A pull request check is failing. Please look into it.' })
    }
  })
  return next(e)
})
```

**Starting the turn.** The timer's callback runs outside any event and starts no turn by itself. `$.prompt.submit({ text })` is what gets Claude's attention: it waits for the session to be idle and then opens a new turn.

**Choosing the sender.** As written, Claude reads a sentence naming the mod as the sender, followed by the text. To present the text as the user's own words with no such sentence, submit it this way:

```javascript
$.prompt.submit({ text: 'Fix the failing check.', asUser: true })
```

**Lifetime.** The polling timer stops after the mod's module reloads. The same holds for a one-shot timer from `$.clock.after`.

**A gap in this version.** If the user has just stopped a turn with Esc or **Stop** and hasn't sent input since, the submission is refused. It resolves with `{ drop: '<reason>' }`, where the reason is `the session was stopped and nobody has sent input since`, and no prompt is queued. Because `reported` is already `true`, the alert would be lost. A complete mod checks `drop`, keeps the text, and submits it again from a `turn.complete` hook.